A dropdown in a city-tour chatbot's admin panel lets operators choose a model, and the developer must fill in the Fable, Mythos, and Haiku groups with exact IDs. The agent depends on uploaded neighborhood guides, so only models that can work with those belong in the menu.

The guides are skills, the reusable file-based expertise of Claude Managed Agents (beta, header `managed-agents-2026-04-01`). Within those three families, the supported IDs are:

- Fable: `claude-fable-5-2`, `claude-fable-5-1`, `claude-fable-5`
- Mythos: `claude-mythos-5-2`, `claude-mythos-5-1`, `claude-mythos-5`, `claude-mythos-preview`
- Haiku: `claude-haiku-5-5`, `claude-haiku-4-5-20251001`

The chosen ID goes into the `model` argument of `client.beta.agents.create(...)` in the Python SDK, next to the `skills` list. The older Haiku entry carries a date suffix, which the dropdown value should reproduce in full. Several Opus and Sonnet models are supported as well and would form their own groups.